**Calling Claude from an iOS or macOS app without shipping an API key**

A developer who wants an iPhone or Mac app to call the Claude API at `api.anthropic.com` directly, with no embedded API key and no proxy, can use App Attest on physical devices. Requesting a challenge, attesting the device, obtaining an access token and replacing expired tokens all happen automatically, so no attestation code needs writing. The library that does this work and holds the App Attest configuration is Anthropic's Swift package for Apple Foundation Models, named Claude for Foundation Models. It needs the OS 27 betas and is itself a beta release whose APIs might change.